**I've held off connecting any shopping or travel apps to Claude because I assumed it could just spend my money once it has access. Is that how it works?**

That isn't how it works. Claude doesn't transact on its own through connected apps, the outside services you link to it. Before it books, buys, or reserves anything on your behalf, Claude checks with you first. When a connected app has a booking or purchase flow, you confirm the details before anything is finalized.

Take Instacart as an example. If you ask for help putting together a dinner, Claude can start building a cart, but the purchase waits until you have confirmed the details. The same check applies to bookings and reservations in other connected apps.